The `web-fetch` subagent, built into Claude Code to read web pages for Claude, reads a page in full when it has up to about 48,000 characters. When Claude calls the WebFetch tool itself instead, WebFetch reads the first 100,000 characters. If Claude leaves out the end of a long page, or says that part of it wasn't read, ask it to fetch the next part of the page. That request requires Claude Code v2.1.290 or later.